A file that arrives from outside can hold instructions that its recipient does not see. If Claude is working with that file, the hidden text can steer it into extracting data, modifying records, or carrying out destructive actions. This attack is called prompt injection, and it is why users of the Claude for PowerPoint add-in are warned to stick to files they trust.